Ultrareview, Claude Code's deeper cloud review, isn't available on three providers: Amazon Bedrock, Google Cloud's Agent Platform, and Microsoft Foundry. The command that normally starts it still does something there. If you run the following on one of those providers, Claude Code runs a local review in your session instead of the cloud review:

```text
/code-review ultra
```